**Q: I keep hearing "3x faster" about T-Mobile and Claude. Does that mean all of their software development tripled in speed?**

A: No, the 3x figure is narrower than that. According to Anthropic's December 17, 2026 article, it applies to screen and analytics development by engineers using NexCode, T-Mobile's in-house AI development platform in which they work with Claude. Work of that kind previously took about three days and came down to about one. Other measures in the article showed a different multiple: T-Mobile doubled the speed of delivering new features in its T-Life customer app, and NexCode helped it double its app software release cadence.